# How to give every Claude Code user on a machine the same instructions

A CLAUDE.md file holds persistent written instructions that Claude Code reads at the start of a session. An organization can deploy a centrally managed one, which applies to all users on the machine in whatever repository they open. If the guidance concerns only one repository, commit a project CLAUDE.md to that repository instead. There are two ways to deliver organization-wide content.

## Option 1: deploy a file

1. Create the file at the managed policy location for the operating system:
   - macOS: `/Library/Application Support/ClaudeCode/CLAUDE.md`
   - Linux and WSL: `/etc/claude-code/CLAUDE.md`
   - Windows: `C:\Program Files\ClaudeCode\CLAUDE.md`
2. Distribute it to developer machines with your configuration management system, such as MDM, Group Policy, Ansible, or a similar tool.

## Option 2: use the `claudeMd` key

To avoid shipping a separate file, write the content directly inside `managed-settings.json`:

```json
{
  "claudeMd": "Always run `make lint` before committing.\nNever push directly to main."
}
```

Claude Code honors this key only in managed and policy settings. Placing `claudeMd` in user, project, or local settings has no effect.

## What the two options share

Text delivered through `claudeMd` reaches the same audience as the file: every user on the machine, in any repository. Its precedence also equals that of a managed CLAUDE.md file, which means it loads ahead of the user CLAUDE.md and the project CLAUDE.md.